At a game studio, Dae-ho wants to know why Claude's sessions in one team's Slack channel run in a particular environment. He suspects that the choice was passed down from a channel above it, and he wants to learn which one.

The `anthropic_beta_claude_tag_slack_channels` data source in the Anthropic Terraform provider, a public beta, covers this case. Its `items.sources` attribute gives the settings level behind each value. Both `items.sources.environment_id` and `items.sources.guest_policy` have a `slack_parent_channel` member, and that member has a read-only string `slack_channel_id`. The string is the parent channel's identifier, and it starts with `slch_`.

Dae-ho turns on `include_inherited` so that the levels above the channel count:

```hcl
data "anthropic_beta_claude_tag_slack_channels" "team" {
  slack_workspace_id = "T0123ABCD"
  slack_channel_id   = "C0456EFGH"
  include_inherited  = true
}

output "environment_parent" {
  value = data.anthropic_beta_claude_tag_slack_channels.team.items[0].sources.environment_id.slack_parent_channel
}
```